Twenty minutes and multiple calls is what it once took StubHub customers to track an order, get an event update or access tickets before an event. Those tasks are now handled by the ticket marketplace's chatbot, which runs on Claude. The comparison was made by StubHub's Timothy Addison, its Engineering Org Chief of Staff, and is quoted in Anthropic's case study of the company.